**Admins and users compared: who hears about spend limits in Claude Enterprise**

Claude Enterprise warns both admins and individual users as spend approaches a limit. The two groups share the first threshold and differ on the second, according to Anthropic's July 2, 2026 announcement.

| | Admins | Users |
|---|---|---|
| Form of warning | Spend-threshold alerts on an org-level spend limit | In-app notifications |
| Thresholds | 75% and 90% | 75% and 95% |
| Available response | Raise the cap before anyone gets blocked mid-task | Request a limit increase directly from the admin without leaving Claude |

For an org-level limit of $20,000, chosen here only as an illustration, the admin alerts would come at $15,000 and $18,000.

Users have more than notifications. Admins can extend usage visibility to individuals, which covers cost, product and model breakdowns, and progress against spend limits. The stated aim is that no one hits a surprise cutoff. Users can also follow their own usage trends over time: which products, models and skills they rely on most, and how that activity adds up in spend.

Admins have a further tool when an organization manages limits across many groups. The Admin API moves cost-control workflows into scripts, so that controls scale with the organization. Anthropic names three jobs for it: automating increase-request reviews, identifying members who are close to their spend limit, and flagging rapidly changing usage at scale.